**I turned on "Let Claude work across files" in the Word add-in. How can I tell it's actually linked to my spreadsheet?**

Look at the sidebar of the Claude add-in. With cross-app mode enabled (the mode that lets Claude read from one Microsoft 365 app and make changes in another), connected-app indicators show up there when other Excel, PowerPoint, Word, or Outlook sessions are linked. If Claude can't see your workbook, confirm that the file is open and that Claude for Excel is activated in Excel, under Tools, Add-ins on Mac or Home, Add-ins on Windows. Also check that the setting is on in the Excel add-in, since it has to be enabled in each add-in.